Oskar is a technical writer who wants to confirm what a documentation site's search returns for a given word. He assumes that getting an assistant to do it means writing a script full of element selectors, which he has never learned.

In a Claude Code session with Chrome connected through the Claude in Chrome extension, a browser task is an ordinary-language prompt. Oskar runs `claude --chrome` in his shell and enters something like this:

```text
Go to code.claude.com/docs, click on the search box,
type "hooks", and tell me what results appear
```

Claude opens a new tab and starts the task, then reports the results. If Claude Code asks for permission before a browser action, Oskar approves it. The integration requires a direct Anthropic plan (Pro, Max, Ultra, Team, or Enterprise) and a `/login` sign-in.